Marisol runs a small translation agency and wants to tailor Claude to her work. She expects to hunt through one menu for ready-made abilities, another for links to outside services, and a third for add-on bundles, and she has started a note to track where each one lives.

She can drop the note. Claude's unified directory brings skills, connectors, and plugins together in one place, so she can find and install everything that customizes Claude without switching between separate menus. In Claude or Claude Desktop, she clicks "Customize" in the left sidebar, picks the Skills, Connectors, or Plugins tab, and opens the Discover tab.

If her agency is on a Team or Enterprise plan, the directory has a second use: it is also where skills and plugins published to her organization appear.